The Usage page in Claude Enterprise, found at Organization settings > Usage, opens with the time at limit view, which shows how often members are reaching their spend limits. It reports time at limit per active seat for the current month, both for all members and for power users, defined as the top 10% by spend. The figures are plotted against prior months with a forecast. The page also names the group or limit type responsible for the most time at limit.